`while stop_reason == "tool_use"` is a loop condition that breaks async tools on the Claude Messages API. An async call is one first answered with a `tool_result` whose `status` is `"running"`, and it stays open until its final result is in `messages`. On Claude Opus 4.8 and newer models, Claude can end its turn during that time to tell the user something, and this condition then exits with work unfinished. A loop that stops on `end_turn` has the same flaw. While any async call is running, the loop has to wait for the result and send it in a new `user` message.